Model switching on the Claude API belongs between conversations, not inside one. Changing models partway through cold-starts the prompt cache, so the new model begins without the cached prefix. Where the new model cannot read the old model's thinking blocks, the conversation also carries on without that reasoning. These costs extend to architecture: any multi-model design that routes a single conversation between models inherits them.